Prompt caching in Claude Code is the mechanism that lets the API reuse content it has already processed instead of working through the whole conversation history again on every turn. The reused portion is still read, but it is billed at the cached token rate, and only the part of the request that changed gets full processing. The result is that Claude Code responds faster and costs less to run than it would without caching.